`after_id` and `before_id` are the pagination query parameters for Claude API list endpoints that do not use the `page` and `next_page` cursors. The Message Batches API, the Models API, and several Admin API endpoints take them in place of `page`. Responses from these endpoints return `has_more`, `first_id`, and `last_id` instead of `next_page`. The reference page of each endpoint gives its exact pagination fields.